Auto, the model router in unified Claude (beta, Enterprise plan), matches model size to the task in a chat's first message, choosing among Haiku 5.5, Sonnet 5.5, and Opus 5.5. Simpler tasks tend to go to smaller models, and more complex tasks tend to go to larger ones. If the first message has no task yet, like a greeting, the chat usually starts on Sonnet 5.5. If Auto can't match a task, it uses the member's default model.